To list, create or delete a conversion goal in Savri web analytics from a Claude chat, the tools are `savri_list_goals`, `savri_create_goal` and `savri_delete_goal`. The same three operations exist for properties, under the names `savri_list_properties`, `savri_create_property` and `savri_delete_property`. These six tools are among the 15 that come with the Savri Claude Connector.